A staff engineer faces an update across a giant shared repository that would take weeks by hand, and wonders whether it could be split among many AI sessions at once. Anthropic's case study on Rakuten describes such a project. At the time of the case study, Kenta Naruse, a Machine Learning Engineer at Rakuten, was building an "ambient agent" that breaks complex tasks into 24 parallel Claude Code sessions. Each session handles different aspects of updating Rakuten's massive monorepo, its large shared code repository. The case study says the project would typically take over a month to complete manually. It presents this as work in progress, one of the more ambitious projects inspired by Rakuten's success with Claude Code.